**Queued tool work can miss its window**

Placing tool calls on a background queue is risky in programmatic tool calling, the Claude API feature where Claude's code in a code execution container (`code_execution_20260120` or later) calls your tools. The waiting script allows roughly 4 minutes, measured from its own call, and part of that time has passed before your client sees the pause. A worker that plans around the container's `expires_at` value aims too late, because that time comes after the cutoff. When the wait runs out, the pending call raises `TimeoutError` inside the code.